**Q: Our product needs dependable system actions in Zoom and also an AI agent that explores Zoom data. My guess is we combine the REST API with MCP. Sound right?**

Yes, that combination is the one preferred by the choose-zoom-approach skill, part of the partner-built Zoom plugin in Anthropic's knowledge-work-plugins GitHub repository. It tells Claude to prefer the hybrid `rest-api + zoom-mcp` when the user needs both stable system actions and AI-driven discovery.

The condition is that both needs are present. In the skill's decision table, the Zoom REST API is the primary choice for deterministic backend automation, and Zoom MCP is the primary choice for AI-agent tool workflows over Zoom data. Your product has both kinds of work, which is the case the hybrid addresses.